Someone looking for Claude Academy lessons on tool definitions or the server inspector in the Model Context Protocol (MCP) will find both topics grouped together. The lesson "Defining tools with MCP" is followed by the lesson "The server inspector", and no other lessons share their part. That two-lesson part of the course "Introduction to Model Context Protocol" is called "Hands-on with MCP servers".